Fonts, icons and images each come with a paired add tool and delete tool: `add_fonts` with `delete_fonts`, `add_icons` with `delete_icons`, and `add_images` with `delete_images`. A further asset tool, `create_asset_upload`, is listed next to them. These asset tools are part of Subframe, a visual design plugin in the Claude marketplace.